**Recovering events missed while disconnected**

Events that occurred while a client was disconnected are recovered by reading the session's history after reconnecting. A client needs this step even if it never sees an error, because several minutes of silence, such as a single long tool call, can lead the server to end the connection cleanly. Ordinary drops happen too. Reconnecting until the turn is over is part of consuming the event stream of any Claude Managed Agents session with async tools turned on.